**Q: How detailed should the scope of work be in a proposal drafted with the proposal-builder skill from Anthropic's Small Business plugin?**

Detailed enough that a stranger could tell whether the work was completed. That is the test the skill sets for "What we'll do", the scope portion of its fallback proposal structure. It asks for specifics: quantities, equipment, locations, and sequence where sequence matters.

The skill illustrates the difference with an HVAC job. "Upgrade the HVAC system" is not scope. "Replace five rooftop units with Carrier 48TC, reconnect existing ductwork and electrical, haul away old units" is, because it names how many units, which model, the reconnections and the haul-away.